A QA lead sees an all-green test summary for a rewritten payroll module and is suspicious, because she has been fooled before by runs in which every test was quietly skipped. She wants a number showing that something was checked.

In the code-modernization plugin, the `modernize-transform` command tells Claude to count what ran and report it in this form:

```
equivalence cases executed: N
```

An equivalence case checks that the new code behaves like the legacy code, and `N` is how many of them executed. The command gives its reasons directly: a run that executed zero cases proved nothing, and "a suite that is green because everything skipped is not green." The same executed-case count also goes into the module's `TRANSFORMATION_NOTES.md`, where the QA lead can read it later.